Noor's agent for a veterinary clinic keeps notes in a memory store. She wants to run a pass over that store and inspect the outcome, while the original stays untouched until she is satisfied. So far she duplicates the notes manually.

Dreaming in the Anthropic Python SDK offers this choice. Support for dreaming arrived in version 0.117.0 on 2026-07-16, the release that also added support for MCP Tunnels (MCP is the Model Context Protocol). Version 0.122.0, released on 2026-08-13, added `output_behavior` to dream creation. It selects between two results: creating a new memory store, or updating the input store in place.

Noor needs 0.122.0 or later, because versions 0.117.0 through 0.121.0 support dreaming without `output_behavior`. She chooses the new memory store for her trial runs and can choose the in-place update later.